Faster response, reduced manual toil and stronger security outcomes are the results that one CEO attributes to AI agents doing four jobs: triaging alerts, writing queries, summarizing context and adding compliance-ready comments. All of this work, he said, happens inside the customer's own trusted environment. The speaker is William Lowe of Panther, quoted in Anthropic's case study about the company's use of Claude in Amazon Bedrock.